**Q: I run IT at a firm that bills Claude usage back to client-matter numbers. Is the Admin API for project tags actually built for a setup like ours?**

Yes, that is the case Anthropic describes for it. The Admin API for project tags is aimed at IT teams and admins in Claude Enterprise organizations that charge Claude spend back to cost centers or client-matter numbers. With it, your own systems can apply tags to claude.ai projects, so nobody has to tag each project by hand. Your Claude Enterprise usage and cost reports then group by those tags, which for your firm could be the matter numbers. Anthropic announced the feature on Dec 10, 2026 as a beta for eligible Claude Enterprise organizations, so your firm needs to be one of those.